**Multiple-choice quiz: Claude Platform launches of December 15 and 16, 2026**

**1. How could the Rust SDK for the Claude API, in public beta from December 16, 2026, authenticate?**
(a) API key only (b) API key, Workload Identity Federation, or an `ant` CLI profile

*Answer: b.* The SDK also offered typed requests and responses, streaming, structured outputs, retries, pagination, and OpenTelemetry tracing.

**2. Which cloud platform did the Rust SDK leave out at launch?**
(a) Amazon Bedrock (b) Microsoft Foundry (c) Claude Platform on AWS (d) none of these

*Answer: d.* It worked with all three, and with Claude Models on Google Cloud in both the Anthropic managed and Google managed forms. Minor releases could break code until version 1.0.

**3. From December 15, 2026, what did the `traceparent` received by your MCP server reference?**
(a) an MCP client span (b) an `anthropic.compaction` span

*Answer: a.* API tracing, which exports OpenTelemetry spans, made one MCP client span for each request or notification that the Claude API sent to the server, such as `initialize`, `tools/list`, or `tools/call`. This held on the Messages API and in Managed Agents sessions.

**4. How many test users could try a new app for signing in with Claude?**
(a) up to 10 (b) any number

*Answer: a.* The beta of December 16, 2026 let people sign up or sign in to a connector, app, or website with their Claude account. The developer created the app in the Claude Console without requesting access, tested it, and published it for review.

**5. What did the tag breakdown in the Usage and Cost Analytics API cover?**
(a) projects only (b) projects, plus chats and sessions outside them

*Answer: b.* Added on December 16, 2026, it split usage and cost by a tag such as a cost code, in beta for eligible Claude Enterprise organizations.